**How to Get Set Up for Claude Academy's AI Fluency Course**

Before working through "AI Fluency: Framework & Foundations" on Claude Academy, arrange access to a language model. The course has you practice what you learn by working directly with one from start to finish, so this step is a requirement. The first lesson allots about 5 to 10 minutes for it.

1. **Pick an AI system.** The course's examples feature Claude, Anthropic's AI assistant. You are not limited to it. Any language model or AI chatbot you prefer will do, since the principles and skills in the course carry across different AI systems.

2. **Create an account if you chose Claude.** Go to claude.ai and sign up for a free account.

3. **Skip the upgrade.** Completing the course activities does not call for a paid subscription.

4. **Rely on the exercise instructions if Claude is unfamiliar.** Every exercise includes clear guidance to help newcomers get started, so earlier experience with Claude is not needed.

5. **Answer the reflection questions.** The introductory lesson asks you to consider three things before moving on: which challenges you have met when using AI to reach a specific outcome, which possibilities for AI collaboration excite you most, and what you hope to gain from the course.

With a language model available and those questions considered, you are ready for the next lesson, which explains why AI Fluency matters today.